Delete Version removes one version of a skill in the Claude Platform Skills API. The request names both the skill and the version:

```
DELETE /v1/skills/{id}/versions/{version}
```

It is a separate operation from Delete Skill, which has the shorter form:

```
DELETE /v1/skills/{id}
```

Both use the `DELETE` method, so the presence of `/versions/{version}` in the path is what tells them apart.